`workflow_run_id` appears in two places that identify a workflow run's threads in Claude Managed Agents (beta): on the thread itself and on the `session.thread_created` event that announces it. A workflow run is one execution of an agent-written program that runs many agents. For threads outside any run, and for their creation events, the field is empty. JSON shows that as `null`, Python and Rust as `None`, Ruby as `nil`, Java as `Optional.empty()`, and Go as `""`.